**Lab: observe `url_sources` at work in the Claude Messages API**

*Goal.* See how a client-side tool result can make a URL eligible for the web fetch tool, then close that path.

*Setup.* Define a client tool named `run_code` that executes Python written by Claude and returns whatever it prints. Add web fetch to the same `tools` array.

**Part 1: defaults.** Use `{"type": "web_fetch_20260318", "name": "web_fetch"}`. Take a conversation in which Claude's code prints a URL and your application returns that output as the tool result. The URL now passes validation. Client-side tool results count as a source by default, even when they merely echo Claude's text, as printed output, a command that prints its input, or an error quoting it all do.

**Part 2: filter the runner.** Replace the fetch definition, leaving `run_code` in `tools`:

```json
{
  "type": "web_fetch_20260318",
  "name": "web_fetch",
  "url_sources": {
    "client_tool_results": {
      "type": "except",
      "tools": [{ "type": "tool_reference", "name": "run_code" }]
    }
  }
}
```

A fetch of a URL seen only in that output now returns `url_not_in_prior_context`, the same code that a never-mentioned URL gets.

**Part 3: find the failure.** The HTTP status remains 200. Open the `web_fetch_tool_result` block and check `content.type`. In Part 2 it is `web_fetch_tool_result_error` with an `error_code`; a successful fetch shows `web_fetch_result`. Claude is given the error and carries on with the turn.

**Part 4: widen the exclusion.** Other client tools can echo Claude's text as well. Set `"client_tool_results": {"type": "none"}` and no client-side tool result counts as a source.